**Recognizing a third-party MCP implementation and linking to its docs**

A Model Context Protocol (MCP) client may want to show users which third-party implementation they are dealing with and offer a direct link to its documentation. Two optional fields on the `Implementation` schema serve those needs: `icons` supplies the visual identification, and `websiteUrl` supplies the link. Both came from the proposal SEP-973 (created 2025-07-15, status Final), which is a historical record that omits later protocol changes, so implementers should check the current specification.